Ending someone's membership and merely signing them out are separate actions in a Claude Enterprise (claude.ai) organization, and the Claude Admin API gives each its own endpoint. Removal is `DELETE /v1/organizations/users/{user_id}`. A sign-out everywhere that leaves the person a member is the beta `POST /v1/organizations/users/{user_id}/sign_out`. A role change goes to `POST /v1/organizations/users/{user_id}`. To find the right person beforehand, list members or search by email with `GET /v1/organizations/users`, and read one record with `GET /v1/organizations/users/{user_id}`.